A sum of $35M was the size of the fund that Anthropic said it was launching to help secure open-source software. The statement came on August 21, 2026, in the same changelog entry that told security teams on Claude Enterprise plans they could use Claude Mythos 5 in Claude Security in public beta.